Labeling a usage-credits cap "unlimited" on a Team or Enterprise plan just because the value is `null` is a mistake. The `null` only says that this account doesn't have its own spending cap. The field in question is `monthly_limit`, found at `rate_limits.extra_usage.monthly_limit` in `SDKUsageReport`, the type the TypeScript Agent SDK uses for the `/usage` report. That type is experimental and is exported by Agent SDK v0.3.273 and later versions.